**What does a coding assistant need from me before it generates eval cases from my repo?**

Give it three to five real examples of inputs to your Claude app, plus one sentence on what makes a case hard in your domain. For a recipe assistant, that sentence might be "hard cases combine a substitution with a change in serving size."

With those in hand, it can read the system prompt, tool descriptions, docs and tests, then synthesize variations of your examples instead of inventing cases from the prompt alone. Don't let it start cold. Synthesis from the codebase is the lowest-fidelity source of eval inputs, below production logs, support tickets and hand-written examples, and whoever relies on the resulting score should be told so.